A golf club's booking assistant captures the tee sheet, a dense grid of time slots, and asks Claude Opus 5.5 to click the 9:40 slot. The message builder adds the picture first and the request afterward, and clicks sometimes land on a neighboring row.

Block order matters with the Claude API's computer use tool, `computer_toolset_20260801`. When a user turn holds both an instruction and a screenshot, the instruction text belongs before the image in the `content` array:

1. The text block: "Click the open 9:40 slot on the first tee."
2. The `image` block with the screenshot of the tee sheet.

For supported models, Claude Opus 5.5 included, having the description of the target before the image is processed improves click accuracy. The developer keeps both blocks unchanged and swaps their positions in the array.